Sofia edits a trade newsletter with fixed column space, so every summary must land within a set number of words. She wonders whether better-written instructions could keep lengths in range.

Anthropic tested this when it introduced the prompt improver in the Anthropic Console on October 14, 2024. The improver has Claude automatically refine an existing prompt. In the summarization test, Claude was given ten Wikipedia articles and an instruction to write summaries within a specific word count range. After the prompt had been run through the prompt improver, adherence to that instruction was 100%. Anthropic reported the result for "Claude" without naming a model version for this test, and the sample was ten articles. Sofia can run her own summary prompt through the improver and check the word counts it yields.